The `x-amz-security-token` header belongs in a cURL request to Claude Platform on AWS only when the request uses temporary credentials, such as those from IAM roles, SSO or STS. With long-term IAM user credentials, omit it. The SDK clients for the platform handle the header automatically, based on where the credentials come from.